**Getting the right shape of output the first time**

Marcus, a customer success manager, asked for "something on renewals" ahead of his quarterly business review (QBR). He received several pages of prose when he needed a single slide, so he had to run the task again.

Claude Cowork prompts work better when they name the deliverable, which means stating its format and length. Phrases such as "a one-page brief," "a slide for the QBR," or "a ranked list with notes per candidate" tell Claude what the finished piece should look like. Those specifics save having to regenerate the output.

For Marcus, the fix is a short change to the opening of his prompt: "Make a slide for the QBR on renewals." If his director wanted a written handout, he would ask for "a one-page brief" and settle the length as well as the format.